**No download button for the eligibility list in the Claude Console**

Searching the Claude Console for a way to download the Enterprise Frontier Safeguards (EFS) eligibility list turns up nothing, because no such control exists. The API is the route for fetching it. If the API isn't an option for you, the list can arrive as CSV files, one per version and each accompanied by its version ID. Request these from your Anthropic account team.